`POST /v1/agents` and `GET /v1/agents` are the two collection-level endpoints of the beta Agents API in Anthropic's Claude API reference. They share one path and differ only in the HTTP method. The `POST` request is the Create Agent operation, which makes a new agent, and the `GET` request is the List Agents operation, which lists agents.

```
POST /v1/agents   # Create Agent
GET  /v1/agents   # List Agents
```